Since November 23, 2026, Claude Opus 4.5 has carried the lifecycle status Deprecated. A deprecated model still works, so existing requests continue to function, but Anthropic no longer recommends it. The status has an end date: Claude Opus 4.5 retires on January 22, 2027, and applications that call it must switch to another model before that day. Anthropic names Claude Opus 5.6, the current Opus model, as the recommended replacement.